A customer who reaches the Linked billing approval page (beta, Claude API) under a personal Claude account, when they meant to use a work account, fixes it themselves: the page shows who is signed in and offers a switch, and it may request a fresh sign-in. The developer's app cannot steer the choice. Sending the OpenID Connect parameters `login_hint` or `prompt=select_account` leaves the account as it is.